**I always assumed I had to restart Claude Code after toggling plugins in the panel. Is that still needed?**

No restart is needed. When you close the `/plugin` panel while it holds pending changes that you made there, Claude Code runs `/reload-plugins` on your behalf, which applies them.

One case behaves differently. If reloading would invalidate the prompt cache, Claude Code shows a warning and doesn't apply the changes; they stay pending. To go ahead despite the warning, run this in the session:

```text
/reload-plugins --force
```

So if you close the panel, see that warning, and find the plugin's state unchanged in your session, the changes are waiting on the forced reload.